Two maintainers of an internal analytics repository disagree. One wants every change in how pull requests get rated to pass through review. The other doesn't want the rating to stop working one day because of a fixed setting.

Their rating is a custom classifier in Claude Approvals (public beta for Team and Enterprise organizations): a question that a Claude model answers, defined in `def.yml`. The dispute is about its `model` key, and each choice carries one of their worries.

Naming a model family, such as `opus` or `sonnet`, means the classifier's model, cost, and answers can change with no pull request. Naming an exact Claude API model ID fixes which model answers, but the classifier stops loading when that model is retired. If they choose the exact ID, someone has to update `def.yml` when the retirement comes.